**Each of our users saves a preferred language in their profile, so I can't hard-code one. How should that setting reach Claude?**

Interpolate it into the system prompt when you build the request, rather than counting on Claude to infer the language from the user's message. In the Python SDK with Claude Opus 5.6:

```python
client = anthropic.Anthropic()
language = "Korean"  # the user's chosen language

message = client.messages.create(
    model="claude-opus-5-6",
    max_tokens=1024,
    system=f"Always respond in {language}, regardless of the language the user writes in.",
    messages=[{"role": "user", "content": "Where is my order?"}],
)
```

Someone who selected Korean may still type in English, and the explicit instruction tells Claude which language was chosen. The system prompt is the most reliable place for it, since the instruction stays stable throughout the conversation.